# Worked Example: Applying saas-msa-review to a Survey Tool Contract

Suppose a company is buying a survey tool that it regards as nice to have. The agreement goes through saas-msa-review, a skill in the commercial-legal plugin of Anthropic's claude-for-legal repository. The contract terms below are hypothetical. Each finding would be compared with the team's recorded position, and the output is a draft for attorney review.

**Auto-renewal.** The draft converts automatically to a multi-year term, accepts cancellation notice only through a portal, and renews at then-current list price. Those map onto three of the skill's four elements: renewal term length, notice method and price on renewal. The fourth is the notice-to-cancel window in days. Other possibilities the skill lists include a same-length or longer term, notice by email, written notice to legal or certified mail, and a same, CPI-capped or uncapped discretionary price. The skill treats a missed notice window, which locks the customer in for another year at a higher price, as the single most common way a SaaS deal goes wrong.

**Price escalation.** The annual escalator is uncapped rather than a fixed percentage or CPI. Overage pricing is unspecified, with no published rate card or premium rate. "Fees" reaches broadly defined "additional services" instead of the subscription alone. All three are listed.

**Uptime.** This category is skipped. The skill says SLA terms matter only when the business depends on the service being up. For a critical system, the review would cover the uptime commitment, measurement period, service-credit remedy, scheduled maintenance exclusions, and the interaction of credit-as-sole-remedy with the liability cap.

**Service changes.** The vendor may make material adverse changes on notice only, short of a right to terminate on material degradation. The review also records the deprecation notice period for relied-on features and whether a replacement sits in the same price tier or a higher one.